**If the household doesn't turn up in Wealthbox, surely Claude checks Redtail before bothering me with a question in the estate brief?**

No, the estate-and-tax-brief skill in Claude for Financial Advisors forbids exactly that search. When two systems overlap, Claude must not read or search the second one until the advisor names the book of record, because which system holds the household is the advisor's to say. The question comes as soon as the first search returns, whether it found a match, several candidates (which go in the same question), nothing, or an error Claude can't read. The skill's example wording for an unresolved name is: "I couldn't find the Vasquez household in Wealthbox — is Redtail their book of record, or do they go by another name?"